Archiving an agent in Claude Managed Agents (`POST /v1/agents/{id}/archive`) is permanent. The API has no unarchive operation, so the step can't be reversed. Agents also have no `delete`, which makes archived the terminal state of an agent's lifecycle. Because new sessions can't reference an archived agent, a production agent should never be archived as part of routine cleanup.